**`send_query` in `observability_agent/agent.py`**

`send_query` is an async Python function from the Claude Cookbook's `observability_agent/agent.py` module, shown in the notebook "The observability agent" (September 12, 2025). It packages the observability pattern, a Claude Agent SDK agent that inspects GitHub CI through the GitHub MCP (Model Context Protocol) server, for reuse. You import it and await it with a prompt string.

```python
from observability_agent.agent import send_query

result = await send_query(
    "Check the CI status for the last 2 runs in anthropics/claude-agent-sdk-python. Just do 3 tool calls, be efficient."
)
```